Timing bugs bite a board-game publisher's rules checker: a tester interrupts just as a batch finishes, the session goes idle with nothing open, and the client reports success before the agent has looked at the batch.

The checker is a Claude Managed Agents (beta) agent whose batches are workflow runs from dynamic workflows. After a run ends, the agent still has to read the server's ending notice, and an idle caused by the client's own request doesn't show that it has.

The client asks whether a run has ended since the last idle that counted. If one has, it waits for the next idle, and after an interrupt it counts only an idle that comes after its next `user.message` or `user.define_outcome`. If no run ended in that time, it treats the idle like any other. The tester's case is the first kind, so the checker sends a `user.message` and counts from there.